**`"europe-west1"` and `"us-east5"` as regional endpoint values**

`"europe-west1"` and `"us-east5"` are examples of region names that select a regional endpoint on Claude Models on Google Cloud (Google managed). The name fills the host pattern `{region}-aiplatform.googleapis.com`, and requests go to that region only. Regional endpoints are meant for single-region data residency or strict compliance mandates. They serve Claude Sonnet 4.6 and earlier models only. On Claude 4.5 and later models they cost 10 percent more than global endpoints, a premium that reflects infrastructure costs for dedicated regional capacity.